**Q: If there are two reasonable ways to fix my PR, PR Steward will ask me which I prefer first, right?**

By default, it won't. PR Steward, the Claude agent that pushes fixes to GitHub pull requests you open, chooses the approach on its own when you've given it no instructions, and it doesn't ask you to pick. Like its other defaults, this is an instruction to Claude that describes what PR Steward aims to do.

If you care how the work is done on a pull request that you opened, start a comment there with `@claude` and say what you want. For every pull request that you open, you can enter instructions in your settings on claude.ai.